A coffee roaster has run its wholesale-order assistant on the Claude API for some time and now wants the charges billed through Google Cloud Marketplace. The developer's migration ticket says "billing change only, account stays the same."

That ticket needs rewriting. Claude Models on Google Cloud (Anthropic managed) is the right fit, being the Anthropic-operated Claude API with Google Cloud Marketplace billing. Its setup, however, creates a new Anthropic organization, separate from any that the company already has.

Several things attached to the old organization don't follow:

- Workspaces don't carry over, so the old workspace ID isn't the one to configure. The ID for `ANTHROPIC_GOOGLE_CLOUD_WORKSPACE_ID` is found in the new organization's Claude Console, under Settings > Workspaces.
- Console settings don't carry over.
- A Zero Data Retention arrangement, if the old organization has one, doesn't extend to the new organization.